**Q: The CLAUDE.md in anthropic-sdk-typescript is just contributor notes, so I can edit any part of it directly, right?**

No, only one part of that file is meant for direct edits. CLAUDE.md gives human and AI contributors context on how the anthropic-sdk-typescript repository is put together, along with the things reviews most often come back to. The generator writes all of it except the part headed "This repository's own rules".

Rules about the repository's hand-written code go under that heading. A change anywhere else in the file belongs in the generator, so the fix for generated text is made there and not in CLAUDE.md itself.